**Who can see a GitHub token in a Claude Code cloud session?**

Keeping a GitHub credential out of both the environment configuration and the session VM is a matter of configuring no token and relying on the GitHub proxy to authenticate. A script that must use a real token directly needs the other path, where the value reaches the container unchanged and the `gh` CLI uses it too. That path exposes the token to everyone who uses the cloud environment. You take it by defining `GH_TOKEN` or `GITHUB_TOKEN` in the environment settings.